A wedding-planning assistant tried to cut off a venue's billing and got a `503` back. Since then the venue has signed up again, and the developer fears that cleaning up will break the fresh link.

A `503` from the Claude API's unlink endpoint, `POST /v1/user_profiles/{id}/unlink`, means that only some connections might have ended. In Linked billing (Claude Platform OAuth, beta, subject to change), the fix is a revocation request to `auth.claude.com` for each `connection_id` stored before the failed call. It works at any time, ends what's left, and leaves newer connections alone. In Python:

```python
import os
from pathlib import Path

import httpx2

assertion_file = Path(os.environ["CLIENT_ASSERTION_FILE"])

for connection_id in ["ocon_01HV9Z"]:  # stored before the 503
    response = httpx2.post(
        "https://auth.claude.com/v1/oauth/revoke",
        json={
            "connection_id": connection_id,
            "client_id": "clid_01ABcDeFgHiJkLmNoPqRsTuV",
            "client_assertion_type": "urn:ietf:params:oauth:client-assertion-type:jwt-bearer",
            "client_assertion": assertion_file.read_text().strip(),
        },
        timeout=10,
    )
    if not response.is_success:
        raise RuntimeError(f"Revoke failed: {response.status_code} {response.text}")
```

The file holds your app's client assertion JWT.